**Getting session titles into exported telemetry**

To see Code and Cowork session titles in OpenTelemetry data from a third-party (3P) deployment of Claude Desktop, two settings matter. `otlpDesktopLogLevel` has to be `info` or lower for the event to be sent, and `otlpContentCapture` has to contain `userPrompts`, or the title text is left out. The event also holds the Claude Code session ID, which serves as the value to join on. It is named `desktop_session_title_set` and arrived with v1.44121.1 on 2026-09-02.